Two developers share a sailing school's study app. One formats the knot guide that accompanies each student question, and the other formats what the tide table tool returns. Their code has drifted apart, and requests that include both now fail.

One formatter is enough. The Claude Messages API uses an identical `search_result` block, its format for citable content, in a user message and in a `tool_result`: `type`, `source`, `title`, a `content` array of text blocks, and `citations`. In Python:

```python
def to_search_result(source, title, passages):
    return {
        "type": "search_result",
        "source": source,
        "title": title,
        "content": [{"type": "text", "text": p} for p in passages],
        "citations": {"enabled": True},
    }
```

Sharing it also removes the failure. The tide code left `citations` out, which means disabled by default, while the knot code enabled it. All search results in a request must have citations enabled, or all disabled, and mixed settings produce an error.